A non-lawyer about to end a legal hold is first asked whether an attorney has reviewed the decision. When the answer is no, the user receives a one-page brief to take to counsel, setting out the matter's status, the reason for releasing now, exposure from related claims, appeals and statutes of limitations, the effect on custodians, possible failures and questions to raise. No release notice goes out until the user gives an explicit yes. The role comes from the `## Who's using this` heading in the plugin's CLAUDE.md, which the legal-hold skill in Anthropic's litigation-legal plugin (claude-for-legal repository) checks beforehand.